Some third-party Claude Desktop deployments run all sessions on a server (not an SSH host) and none on people's devices. Shell prompts in that arrangement were untouched by v5.11492.5 (2026-11-13), since the Claude Code doing the work belongs to the server, not to the desktop app. Administrators should therefore not copy over the setting that undoes the new sandbox prompts in other setups. Such a server will not start sessions if its managed settings contain `autoAllowBashIfSandboxed`.